**Two ways to supply AWS credentials**

Olu, a cloud administrator, is reviewing a teammate's script that reaches Claude using an AWS account. The access key is typed straight into the script, while Olu's machines already hold credentials in their usual place. He wants to know whether typing them in is the only choice.

The reference answers in the Claude Cookbook's Retrieval Augmented Generation guide (July 2, 2024) describe two main ways to authenticate with AWS credentials. The first is to provide them directly: the AWS access key and secret key, with an optional `aws_session_token`. The second is to rely on the default AWS credential providers, such as the `~/.aws/credentials` file or environment variables. The teammate's script uses the first method. Olu can switch to the second, so that the credentials come from the file or the environment variables on each machine.